**`CLAUDE_AX_PREPARK_MS`**

`CLAUDE_AX_PREPARK_MS` is a Claude Code environment variable for screen reader mode, which renders flat text for screen readers. It sets how many milliseconds Claude Code waits before writing a new or changed line. The default is `0`, so there is no wait; before v2.1.287 the default was `50`. Claude Code caps the wait at `5000`. The variable is ignored in project and local settings and requires Claude Code v2.1.233 or later.

```bash
export CLAUDE_AX_PREPARK_MS="50"
claude
```